Enterprise Frontier Safeguards (EFS) works with a bucket on either Amazon S3 or Google Cloud Storage, in a supported region of the chosen cloud. For Amazon S3, Anthropic's recommended region is `us-east-1`. The cloud account and region should be chosen before setup of this Claude Platform beta begins. If the AWS organization uses resource control policies (RCPs) to block outside accounts, an exception for Anthropic's AWS account should be requested early.